**Post-incident review: a subagent changed versions after an unrelated edit**

*What happened.* A team manages Claude Managed Agents with the Anthropic Terraform provider. Its coordinator agent delegates to subagents through this list:

```hcl
multiagent = { multiagent_20261001 = {
  subagents = { enabled = { predefined_agents = [
    { agent = { id = anthropic_beta_agent.triage.id, version = anthropic_beta_agent.triage.version } },
    { agent = { id = anthropic_beta_agent.writer.id } },
    { self = {} },
  ] } }
} }
```

Every change to an agent publishes a new version. The writer had been through several, and the coordinator kept delegating to the one it received at the first apply. An engineer then removed the triage entry, and the coordinator began using the newest writer.

*Cause.* An entry that gives only an `id` takes the latest version at two moments: when it is first applied, and whenever its position in the list changes. Adding or removing an entry above it is such a change. A new version of the agent alone doesn't move it.

*Fix.* The full entry shape is `{ agent = { id = ..., version = ... } }`, in `subagents.enabled.predefined_agents` and in `workflows.enabled.predefined_agents` alike. A literal `version` pins the entry. A reference such as `anthropic_beta_agent.writer.version` tracks the agent, so the apply that changes the writer also updates the list. The team chose a literal. The `{ self = {} }` entry, which lets the coordinator delegate to copies of itself, stayed as it was.

*Related check.* The team's `anthropic_beta_deployment` also omitted `version`, so it had stayed on its version through each agent update. To have it follow the agent, they wrote `agent = { agent = { id = anthropic_beta_agent.coordinator.id, version = anthropic_beta_agent.coordinator.version } }`.